The monitoring platform behind a board-game rules assistant happily takes large payloads, yet the conversations that the Claude API exports to it arrive trimmed. The developer has looked through his application code and found nothing to change.

For a destination, the OpenTelemetry content limit is set in the Claude Console. That limit caps the prompt and response content in each span, a single step of a trace, and defaults to 0.75 MB. While adding the destination, he does the following:

1. Set **Span content** to **Full content**.
2. In the **Traces** section, open **Advanced**.
3. Set **Maximum content size in MB**.

A higher value keeps long prompts and responses whole, and a full 1M-token context window takes about 4 MB. A lower value suits a platform or proxy that rejects large requests. Selecting a partner platform as the **Provider** makes the Console set a limit which that platform accepts.